Claude Code supports several items from a typical SaaS provider checklist, according to Anthropic's "The enterprise guide to securing coding agents," which advises holding AI providers to a similar list. The guide cites single sign-on, role-based access control (Enterprise), and a SOC 2 Type 2 report and ISO 27001 certificate in the Anthropic Trust Center. Anthropic also states that under its commercial terms it doesn't train generative models on code or prompts, unless the organization has chosen to share that data.